**Q: My reading is that single-agent-loop-kit wants the old delegation path deleted after an as-tool change is kept, but the support-desk run left it in. Correct?**

That is right. Step 4 of the anthropics/single-agent-loop-kit process says to delete the old route once the change to calling a subagent as a tool is kept. In the support-desk as-tool run, the person decided on 2026-10-09 to keep the `diagnostics` change but chose to leave the old route in the code, so that the branch stays exactly what was scored (commit 52251d4). As a result, `run_subagent` and the `delegate` dispatch in `app/orchestrator.py` still work for `diagnostics`. The router's enum, which lists the agents it can delegate to, no longer offers it. The plan records this as left open after the keep decision.